# Design note: maintaining `messages` in a Python async-tools loop

For async tools on the Claude Messages API, where a slow call gets a `"running"` result first and a final result later, the API reads each call's state only from the conversation. Four rules govern what the loop writes to `messages`.

**Responses that stay out.** An empty response is never stored. A response whose `stop_reason` is neither `tool_use` nor `end_turn` ends the loop and is left out as well, since `max_tokens`, for one, can cut a tool call short.

**Timing of the append.** When Claude calls the `wait` tool, the application holds that call unanswered until a result arrives or a limit passes. The response enters `messages` after this hold, along with its results, so an error mid-hold leaves no call without an answer.

**Merging results.** If no response has been stored since the last message of results, new results join that message:

```python
last_results = {}  # by tool_use id

def add_response(content):
    if content:
        messages.append({"role": "assistant", "content": content})
        last_results.clear()

def add_results(results):
    if last_results:
        messages.pop()
    for result in results:
        last_results[result["tool_use_id"]] = result
    messages.append({"role": "user", "content": list(last_results.values())})
```

Keying by `tool_use_id` makes a newer result overwrite the older one. That is correct for a final result that follows a first running result. Progress updates, which also use `"running"`, need separate handling.

**Exit.** A `finally` block gathers finished results and marks each remaining call `"status": "failed"` with text such as "This tool call was stopped before it finished. Its outcome is unknown." It then halts the work with `stop.set()` on the loop's `threading.Event` and `executor.shutdown(wait=False, cancel_futures=True)` on its thread pool, and passes the results to `add_results`. Nothing is sent to the API at this point. The results matter when the conversation is saved and sent again later.